**Q: For a "top 10" widget of Claude token usage, setting `limit` to 10 should be enough, right?**

Not if your code reads every result. In the Usage and Cost Analytics API (beta), `limit` sets only the page size. The Python SDK fetches the remaining pages as you iterate, and the `ant` CLI does the same, so a full loop goes past 10 rows whenever more exist. To keep ten, stop reading yourself:

```python
client = anthropic.Anthropic()

rows = client.beta.organization.analytics.usage.list(
    starting_at="2026-09-01T00:00:00Z",
    ending_at="2026-09-08T00:00:00Z",
    time_bucket_width="1d",
    group_by=["model"],
    limit=10,
)

for i, row in enumerate(rows):
    if i == 10:
        break
    print(row.starting_at, row.group.model, row.usage.total_tokens)
```

This query returns rows largest `total_tokens` first, so the ten printed are the biggest model-and-day combinations.